**What the Bio-Research plugin contains**

Anthropic's Bio-Research plugin is a single package for life science researchers that consolidates 11 MCP server integrations and 5 analysis skills. The MCP servers act as its data sources and tools, while the skills are analysis workflows. Its five skills are Single-Cell RNA QC, scvi-tools, Nextflow Pipelines, Instrument Data to Allotrope, and Scientific Problem Selection.